# How to Turn Meeting Notes into a Deck with Claude Slides

Claude Slides makes presentations as artifacts, which are outputs that open in a window beside the conversation. It is a paid-plan experience that must be turned on for your plan, and on Team and Enterprise also by your admin.

1. **Choose a starting point.** Describe the deck in any conversation, where the composer's Output menu lets you pick a design, slides or a doc. Alternatively, open the Artifacts tab, pick a deck and describe what you need.
2. **Make the request.** For example: "Turn these meeting notes into a five-slide deck for my team meeting." You don't have to supply everything again, because Claude works from the files you've shared, the conversation so far, your project knowledge and your connected tools.
3. **Let Claude draft.** It outlines the presentation, writes it and lays out every slide. A report or an existing conversation works as input just as notes do.
4. **Revise with any mix of three methods.** Edit a slide directly, which suits typos and adding your own images. Leave a comment on the exact slide or element, and Claude makes the change there. Or ask in the conversation, and Claude takes the next pass while showing each change. Direct edits and comments belong to the design, deck and doc experiences and happen on desktop or web.
5. **Present or export.** You can present without leaving Claude. When the deck has to go elsewhere, export it to .pptx or .pdf, or copy or download it from the artifact window. Other types have their own formats: designs go to .pptx, .pdf or .html, and docs to Google Docs or .docx.